**Q: Is web fetch turned on the same way in the Messages API and in Managed Agents?**

No, the two products differ. In the Messages API, you enable it by adding a `web_fetch` tool to the request's `tools` array, as in this Python SDK call:

```python
client = anthropic.Anthropic()

response = client.messages.create(
    model="claude-opus-5-6",
    max_tokens=4096,
    messages=[
        {
            "role": "user",
            "content": "Summarize https://example.com/research-paper",
        }
    ],
    tools=[{"type": "web_fetch_20260318", "name": "web_fetch"}],
)
```

In Managed Agents, web fetch is already on by default as part of the agent toolset. That form of the tool comes without three settings: `max_uses`, `citations` and `cache_control`. Keep that gap in mind if you move a Messages API integration that relies on any of them over to Managed Agents.